A front-end developer named Tobias has his company logo encoded as a long text string and plans to hand that string to his Zoom App so it appears as an overlay. That format is the wrong one. According to the Layers API reference in the partner-built Zoom plugin of Anthropic's knowledge-work-plugins repository, the `imageData` parameter of the Zoom Apps SDK's `drawImage()` must be a standard JavaScript `ImageData` object, holding width, height and pixel bytes, and not a base64 data URL.

The way to get one is to draw on a canvas element and read the pixels back with `getImageData()`:

```javascript
const canvas = document.createElement('canvas');
canvas.width = 1280;
canvas.height = 720;
const ctx = canvas.getContext('2d');
// ... draw on canvas ...
const imageData = ctx.getImageData(0, 0, canvas.width, canvas.height);

const { imageId } = await zoomSdk.drawImage({
  imageData,
  x: 0, y: 0,
  zIndex: 0
});
```

Tobias draws the logo on the canvas at the commented line.